Extracting named values from an identity token's claims with CEL expressions is not yet available on Claude API workload identity federation rules. A field is reserved for it, shaped as `{name: expr}` pairs with null meaning "clear them", but a request that puts any non-empty value there fails with a 400 error. That field is `attributes` in the beta Update Federation Rule request body.